Web fetch, the Claude Managed Agents feature through which an agent fetches URLs, remains available when a session uses async tools. Managed Agents is in beta under the header `managed-agents-2026-04-01`. One caveat concerns where a URL comes from: an address delivered inside a custom tool's result might not count as a URL that appeared in the session. When the agent has to fetch such an address, the developer checks that it is an expected one and passes it along in a `user.message`.